**Worked example: planning a trimmed eval loop for a Claude app**

A team is rewriting the prompt of a Claude-powered app and has an eval of 200 cases. All figures here are illustrative.

The pilot covers 20 cases and takes 4 minutes from start to finish. Scaling by case count gives the time for the full set: 4 × (200 / 20) = 40 minutes.

Suppose the pilot's `usage` works out to $0.05 per case, ranging from $0.03 to $0.09, and the team wants 3 reps, meaning three repetitions of every case. The full run is 200 × 3 × $0.05 = $30, with a range of $18 to $54. The team writes the multiplication out so its assumptions can be checked.

Paying that in every round is judged too much, so the team trims. It ranks cases from pilot results by signal, looking at how scores vary across reps, how far a case sits from the median, and where judging disagrees. It keeps the top K, here 10. Cases with a fixed outcome, always passing or always failing, reveal nothing between rounds.

Because the count changed, the math is presented again: 10 × 3 × $0.05 = $1.50 per round at the same per-case figure.

The schedule becomes:

1. All 200 cases once on the baseline.
2. The 10 cases in each round of prompt changes.
3. All 200 cases once on the winning prompt, to confirm.

The winner's 200-case score is compared with the baseline's 200-case score. It is never set against a 10-case score, as the two sets are distinct populations. When the full run completes, its measured cost replaces the $30 projection.